**Tool definitions as part of the checked prefix**

A tool definition consists of a name, a description and an `input_schema`, and preserved thinking on the Claude API compares all three. The comparison belongs to the prefix check, run by models such as Claude Fable 5.1 to confirm that what preceded a `thinking` block has not changed. Descriptions get no exemption: altering a single tool's description partway through a conversation invalidates every thinking block produced before the alteration. A `defer_loading: true` tool is excluded until something references it.